**Does Anthropic's Zoom plugin have a quick checklist I can run before I sink hours into debugging a Video SDK web app?**

Yes. The Zoom plugin is a Claude plugin for planning, building and debugging Zoom integrations, and it sits in the `partner-built` folder of Anthropic's knowledge-work-plugins repository on GitHub. Its video-sdk skill includes a document titled "Video SDK Web 5-Minute Preflight Runbook", found at `skills/video-sdk/web/RUNBOOK.md` inside the plugin. The runbook opens with the instruction "Use this before deep debugging." It walks through the integration surface, credentials, lifecycle order, event handling and cleanup, then offers quick probes and a short decision tree for common failures.